**Telling apart linked billing errors that share a status**

Catching an exception class in the Anthropic SDK narrows a linked billing refusal (Claude Platform OAuth, beta) only to its HTTP status, because outside Go one class spans every error with that status. Go narrows it even less: a single type, `*anthropic.Error`, represents all statuses, and its `StatusCode` has to be inspected. Separating `user_profile_billing_not_authorized` from `user_profile_not_billable`, both `403`s, takes a second step of reading the error code. Python and Ruby call it `error_code`. TypeScript has `errorCode`, C# has `ErrorCode`, Go has `ErrorCode()`, Java has `errorCode()` and PHP has `getErrorCode()`.